Front-desk software at each hotel in a chain starts its own agent sessions, while a central Python service answers the room-availability calls. The central team has been guessing each session's behavior from the hotel's name.

Claude Managed Agents (beta) puts the answer on the session response. Its `async_tools` field (Java, PHP: `asyncTools`; C#, Go: `AsyncTools`) shows whether async tools are on, the mode in which the agent keeps working while its tool calls run. Code that didn't create the session checks it to select how to answer calls:

```python
if session.async_tools.type == "enabled":
    print("act on each tool call's own event")
```

The check has to be lenient. A `type` (C#, Go: `Type`) or a field inside `async_tools` that the service doesn't recognize shouldn't break it, so the service must not fail on unfamiliar values.